**`workspaces.members.retrieve`, `update` and `remove` (Anthropic TypeScript SDK, beta)**

`retrieve`, `update` and `remove` on `client.beta.organization.workspaces.members` act on one member of a workspace. These beta methods of the Anthropic TypeScript SDK send GET, POST and DELETE respectively to `/v1/organizations/workspaces/{workspace_id}/members/{user_id}`. All three take the user ID as their first argument rather than the workspace ID. `retrieve` and `update` return `BetaWorkspaceMember`, and `remove` returns `MemberRemoveResponse`.

```ts
client.beta.organization.workspaces.members.retrieve(userID, { ...params }) // GET
client.beta.organization.workspaces.members.update(userID, { ...params })   // POST
client.beta.organization.workspaces.members.remove(userID, { ...params })   // DELETE
```